# Three Zoom Meeting Patterns Compared

The Zoom plugin, kept under `partner-built/zoom-plugin` in Anthropic's `knowledge-work-plugins` GitHub repository, has a `rest-api` skill with a meeting lifecycle example. That example shows three common patterns for creating meetings with the Zoom REST API: a recurring series, a meeting with registration, and a PMI (personal room) meeting. All three build a meeting object and pass it to one helper:

```javascript
async function createMeeting(accessToken, meetingData) {
  const response = await fetch('https://api.zoom.us/v2/users/me/meetings', {
    method: 'POST',
    headers: {
      'Authorization': `Bearer ${accessToken}`,
      'Content-Type': 'application/json'
    },
    body: JSON.stringify(meetingData)
  });

  if (!response.ok) {
    const error = await response.json();
    throw new Error(`Failed to create meeting: ${error.message}`);
  }

  return await response.json();
}
```

The patterns differ only in the object that they send.

| Pattern | `type` | Meaning of the type | Timing fields | Distinguishing fields |
|---|---|---|---|---|
| Recurring series | `8` | Recurring with fixed time | `start_time`, `duration` | `recurrence` object |
| Registration | `2` | Scheduled | `start_time`, `duration` | `approval_type: 0`, `registration_type: 1` |
| PMI | `3` | Recurring with no fixed time | None in the sample | `use_pmi: true` |

Two of the types are recurring, and time is what separates them. A `type: 8` meeting has a fixed time, so the example gives it a start, a length and a `recurrence` object that defines the repeat schedule. The `type: 3` PMI sample has neither `start_time` nor `duration`, and it sets `join_before_host: true` beside `use_pmi: true`.

Registration does not have a meeting type of its own in the example. It is a scheduled meeting whose `settings` carry the registration behavior: `approval_type: 0` selects automatic approval, and `registration_type: 1` means that attendees register once. The sample also sets `meeting_authentication: false`.